**Tracing a cost increase to thinking**

A migration changed only the model name, yet Claude API spending rose. Thinking is the place to look when the old model had it off by default and the new one is Claude 5 or later. Those models think without being asked, and the thinking is charged as output. Lowering effort is the recommended step, and the number to compare before and after is `usage.output_tokens_details.thinking_tokens`.